**Options on enabled `subagents` in Managed Agents? Same for `workflows`?**

Same two, both optional. In a `multiagent_20261001` config for Claude Managed Agents (beta), enabled `subagents` and enabled `workflows` each accept:

- `predefined_agents`, a list of up to 20 entries
- `inline_agents`, either `{"type": "enabled"}` or `{"type": "disabled"}`, which defaults to enabled

One combination is rejected. Disabling `inline_agents` while `predefined_agents` is empty returns a 400. When you disable it, put at least one agent in the list:

```json
"multiagent": {
  "type": "multiagent_20261001",
  "subagents": {
    "type": "enabled",
    "predefined_agents": ["agent_abc123"],
    "inline_agents": { "type": "disabled" }
  },
  "workflows": { "type": "enabled" }
}
```

Here `workflows` sets neither option, so its `inline_agents` stays at the enabled default.